A connector object from List Connectors in the Claude Connectors API (beta, Claude Enterprise organizations only) describes one remote MCP server. Its `type` is `connector` and its `id` is prefixed `mcpsrv_`. `created_at` is when the organization added it. `name` is the display name, null when it cannot currently be read. `installation_source` is `directory` when it was added from a directory listing and `custom` otherwise. `directory_connector` holds that listing, or null for a custom connector. `managed_auth` says whether managed sign-in through the organization's identity provider is on.